Recusal is one of the responsibilities of a Community Moderator, the Model Context Protocol (MCP) project role that handles Code of Conduct incident reports. Under SEP-2148, the MCP Contributor Ladder created on 2026-01-15, a moderator must recuse from any incident in which they are personally involved. Core Maintainers then handle that incident directly. SEP-2148 has Final status and stands as a historical record of the design as accepted.